**Stable within a process, different across processes**

Some prompts hold steady for as long as the server stays up and change only when it comes back. A user returns to yesterday's thread on Claude Mythos 5.2, and the harness regenerates its first message or `system` text from current code. Because that model has preserved thinking, the Claude API requires the replayed conversation to match the one that produced each reasoning block. An audit therefore checks whether restarts, resumes, deploys or new template versions re-render an ongoing conversation's prompt.